**What's the largest screen resolution Claude Sonnet 5 handles for computer use?**

*I thought computer use only worked at one fixed screenshot size. Is that true on Claude Sonnet 5?*

No, you aren't tied to a single size. Computer use on Claude Sonnet 5, where the model works from screen images you send it, functions across resolutions. The ceiling is 2576px / 3.75MP, where MP stands for megapixels. That figure is a maximum and not a target. In Anthropic's internal computer use testing, 1080p images gave a good balance between performance and cost on Claude Sonnet 5, so you can stay below the 2576px / 3.75MP limit and still get good results.